# Checklist: a monthly spend review for Claude Tag

Claude Tag, Claude's presence in Slack, splits cost information across two claude.ai pages: one for reading trends and one for setting limits. This checklist uses both.

**1. Read the trend.** Open `claude.ai/analytics/claude-tag` and pick a period. Note total spend and projected spend, then look at the breakdowns by channel and by kind of work. This page is the Claude Tag section of the Analytics dashboard, and anyone permitted to view that dashboard can complete this step. Nothing can be changed there, since the page has no controls.

**2. Account for promotional credit.** If a promotional credit covers some usage, the usage page doesn't count that usage and displays it as $0.00. For the current month's list-price spend per channel, including the covered portion, read the **List price** column in the analytics page's **Spend by channel** table.

**3. Look at recurring work.** For a channel you want to examine, open its Configure page and select **Scheduled tasks**. The tab lists every routine in the channel along with its schedule, its status, and when it last ran.

**4. Adjust limits.** An admin goes to `claude.ai/admin-settings/usage/claude-tag`, a page distinct from Claude Tag admin settings, and compares each channel's spend against its limit. Three kinds of limit are held there:

- the organization-wide spend limit
- the default spend limit for channels
- per-channel limits

**Exception.** The usage page is unavailable to organizations billed through a reseller, so step 4 doesn't apply to them as written.